With a leadership meeting an hour away, Owen needs the main complaints from the third quarter. He manages customer support for a furniture retailer and keeps two years of reports in Claude. His first draft question is simply "What are customers worried about?", which could point to any of them.

His reports sit in the knowledge base of a project, the workspace in the Claude app where uploaded documents are available to every chat. Mentioning a specific document by name in a question helps Claude focus its search, so Owen can ask:

```
Based on our Q3 report, what were the top customer concerns?
```

Naming a file is optional. When project knowledge approaches the context window limit, Claude searches the files and retrieves what is relevant on its own, a process called Retrieval Augmented Generation (RAG).